After taking over a Claude Code plugin from a departing colleague, Fatima finds a folder of hook scripts that she didn't write. She wants a quick read on their quality and would rather not check each file separately.

The plugin-dev toolkit in the anthropics/claude-plugins-official repository includes a linter for this in its hook-development skill. `hook-linter.sh` checks hook scripts for common issues and best-practice violations, and it accepts one script or several:

```bash
./hook-linter.sh <hook-script.sh> [hook-script2.sh ...]
```

The examples in the accompanying README show both forms, using a wildcard to lint many files in one command:

```bash
# Lint single script
./hook-linter.sh ../examples/validate-write.sh

# Lint multiple scripts
./hook-linter.sh ../examples/*.sh
```

Fatima points the same kind of wildcard at the inherited folder, so every script there is linted in a single run.